**How to ship a site and set its DNS with the Hostinger Connector**

The Hostinger Connector is a Claude Code plugin for working with Hostinger services. These steps go from sign-in to a deployed site with a DNS record.

1. **Authenticate.** On first use, sign in through your browser with OAuth. As an alternative, get a token from hPanel and set it as `HOSTINGER_API_TOKEN`.

2. **Check that your project type is covered.** One-prompt deployment is available for static sites, Node.js apps (which are built on Hostinger), full WordPress site imports, and WordPress plugins and themes. Static and PHP sites on the Agency Plan are covered as well.

3. **Describe the deployment in ordinary words.** You do not need to learn any commands. According to the plugin's marketplace listing, Claude picks the right tool or deployment skill from your description. Two of the listing's sample prompts fit this step: "deploy my static site to Hostinger" and "deploy this Next.js app to example.com".

4. **Look at the build logs.** The plugin lets Claude check build logs, so you can ask about them without leaving Claude Code.

5. **Handle the domain.** Claude can search for domains and register them through the plugin. It can also edit DNS records and DNS snapshots. For a record that points a name at an IP address, the listing suggests this wording: "create an A record pointing example.com to 1.2.3.4".